Employment agreements, consulting agreements, SOWs (statements of work) and work-for-hire documents get their assignment language examined before anything else is assessed in an IP review under anthropics/claude-for-legal. That step is called the assignment gap check. Reading each clause in isolation is not treated as enough, so cross-clause consistency is checked too. Moral rights, work-for-hire, implied license and patent indemnity are noted as points where jurisdiction has implications. These instructions to Claude come from ip-clause-review, a skill in the ip-legal plugin.